**Troubleshooting: a Managed Agents session waits after a Java client reconnects**

*Symptom.* A Java service using the beta Claude Managed Agents API reconnects to a session, removes duplicates correctly, and then either exits right away or sees no further progress.

*First cause: an unanswered call in the history.* The reconnect pattern lists past events, records their IDs and skips them while tailing live events, so nothing is handled twice. A tool call that paused before the disconnect is among those past events. If its evaluated permission is `ask` (it waits for your allow or deny decision) and it has neither a confirmation nor a result, the client still owes an answer. Look for such calls as you read the history and confirm them:

```java
client.beta().sessions().events().send(session.id(), EventSendParams.builder()
    .addEvent(BetaManagedAgentsUserToolConfirmationEventParams.builder()
        .toolUseId(toolUseId)
        .result(BetaManagedAgentsUserToolConfirmationEventParams.Result.ALLOW)
        .build())
    .build());
```

Use `Result.DENY` to refuse the call.

*Second cause: leaving the loop on every idle event.* An idle event with stop reason `requires_action` says the session is waiting on the client. Stay on the stream, answer each paused call at that call's own event, and break only for other idle reasons:

```java
if (event.isSessionStatusIdle()
        && !event.asSessionStatusIdle().stopReason().isRequiresAction()) break;
```

*If the paused call is a custom tool.* A custom tool is one that your code runs before sending back the result. Read the event's `evaluated_permission` before doing any work. An `ask` has to be confirmed before execution. A `deny` is not executed and receives no answer.